# Choosing a render site for a Claude Code mod

Render sites are the extension points in Claude Code's interface. A mod's `ui.render` hook learns which one it is drawing from `e.component`. The Terminal, the Desktop app and the VS Code extension don't all render the same sites, so start from where your users work.

**Users in all three apps.** Pick from `Pane`, `AbovePrompt`, `UserMessage`, `AssistantMessage`, `ToolUse`, `ToolResult`, `ToolGroup`, `AskUserQuestion` and `Spinner`. Two more qualify with version limits: `AbovePromptList`, the stack of `AbovePrompt` rows, needs Claude Code v2.1.323 or later, and `CommandOutput` needs v2.1.333 or later of the extension in VS Code.

**Terminal and Desktop users.** `SessionMode` and `PromptHint` become available. So does `BesidePrompt`, a cell to the right of the prompt, though the Terminal shows it only in fullscreen rendering.

**Terminal and VS Code users.** `AgentRow` renders in the Terminal and in VS Code's Focus view, from v2.1.326 of Claude Code or the extension.

**Terminal users only.** `Placed`, `ToolProgress`, `TurnDuration` and `InfoNotice` appear nowhere else. `Ask`, the area above a tool's permission prompt, joins them from Claude Code v2.1.333. `Underlay`, a layer visible only where the interface is blank, also requires fullscreen rendering.

**Desktop users only.** `Backdrop` is the single Desktop-only site.

**Controlling order.** `BesidePromptList` is the order of the `BesidePrompt` cells and `UnderlayList` is the order of the `Underlay` layers, each on the same apps as the site it orders. `BesidePrompt`, `Underlay` and both lists require Claude Code v2.1.331 or later.